**How to apply Claude's theme to an MCP App in TypeScript**

Claude describes its current theme to an MCP App through the host context. This procedure reads that context with `@modelcontextprotocol/ext-apps` and keeps the widget in step with it.

1. **Write one function that applies whatever fields are present.** Type its argument as `Partial<McpUiHostContext>`, because updates contain only the fields that changed. Three SDK helpers do the DOM work:
   - `applyDocumentTheme(theme)` sets `<html data-theme>` and the root `color-scheme`, which makes `[data-theme="dark"]` selectors and `light-dark()` values resolve.
   - `applyHostStyleVariables(variables)` copies each entry of `styles.variables` to `:root` as a CSS custom property.
   - `applyHostFonts(fontCss)` injects the host's `@font-face` rules once.
2. **Create the `App` and register the listener first.** The `hostcontextchanged` event delivers later updates, for example when the user toggles dark mode. Attaching it before connecting means an early update isn't lost.
3. **Connect, then apply the initial context.** `getHostContext()` returns it once `connect()` has resolved.

```ts
import {
  App,
  applyDocumentTheme,
  applyHostFonts,
  applyHostStyleVariables,
  type McpUiHostContext,
} from "@modelcontextprotocol/ext-apps";

function applyHostContext(ctx: Partial<McpUiHostContext>) {
  if (ctx.theme) applyDocumentTheme(ctx.theme);
  if (ctx.styles?.variables) applyHostStyleVariables(ctx.styles.variables);
  if (ctx.styles?.css?.fonts) applyHostFonts(ctx.styles.css.fonts);
}

const app = new App({ name: "my-app", version: "1.0.0" });
app.addEventListener("hostcontextchanged", (changed) => applyHostContext(changed));

await app.connect();
const initial = app.getHostContext();
if (initial) applyHostContext(initial);
```

4. **Leave the meta tag in your HTML.** Keep `<meta name="color-scheme" content="light dark" />` in the document head. Although `applyDocumentTheme` sets `color-scheme` at runtime, the first paint happens before your script executes, and the tag prevents an opaque backdrop from flashing at that moment.